The dbt plugin is a listing in the Claude marketplace, found at claude.com/marketplace/plugins/dbt. Its one-line description reads "Explore, query, and build with dbt projects." Once it is added to Claude, a user can discover, query, run and manage their dbt projects directly from Claude. The listing page offers an "Add to Claude" link for adding it.